**While ending unfinished turns on our self-hosted Claude Managed Agents server, I found a session idle with `budget_reached`. Can I treat its turn as dead?**

No. A session that stopped at its budget can carry on with that same turn once someone raises the budget or removes it.

If the turn must never continue, copy the session's files first and then archive the session. You don't have to pause the agent again to do this. Keep the order, though: archiving can't be undone, and the session can lose `/workspace` afterward, so the copy needs to exist before you archive.